Whether the arithmetic in an analysis holds can be tested with five spot-checks: an independent recalculation of a few key numbers, a test that subtotals add up to totals, a look at whether percentages reach 100% or near it where they should, a check of base periods in year-over-year and month-over-month (YoY/MoM) comparisons, and confirmation that every metric uses filters consistently. Claude is told to run these where possible by the validate-data skill in Anthropic's Data Analyst plugin.